# Design note: a mobile front end for an Agent SDK session

**Context.** Our server runs Claude Code through the TypeScript Agent SDK and relays the session to a phone app. The app has a command menu and a status bar, both filled from `SDKSystemMessage`, the init message that describes the session.

**Command menu.** `slash_commands` lists the session's commands. Some of them, such as `exit`, have an interface bound to the local terminal. `terminal_slash_commands` names those entries precisely so that a remote or mobile client can hide them:

```typescript
const terminalBound = message.terminal_slash_commands ?? [];
const menu = message.slash_commands.filter(
  (name) => !terminalBound.includes(name)
);
```

The filter affects display only. These commands can be sent like any other entry in `slash_commands`, so the server won't reject them. The field requires Agent SDK v0.3.229 or later and is present only when it has at least one entry, which explains the fallback to an empty array.

**Fast mode indicator.** The status bar shows `fast_mode_state`, the session's fast mode state. If fast mode is blocked, `fast_mode_disabled_reason` names the check that blocked it, and we show that next to the indicator. The reason needs Claude Code v2.1.219 or later, and both fields are optional.

**Effort indicator: rejected.** We considered showing `effort`, the level set for the next turn (`"low"`, `"medium"`, `"high"`, `"xhigh"`, `"max"`, or `null` when Claude Code sends none), which requires Agent SDK v0.3.234 or later. Claude Code sets the field only on the init message sent to Remote Control clients. The init message that our SDK server reads omits it, so the server would have no value to relay.